A Python developer is building a help widget for a SaaS product. His code has already looked up the relevant article, and he wants a single call that returns an answer pointing back to it.

With the Anthropic Python SDK and the Messages API, he imports `SearchResultBlockParam` and `TextBlockParam` from `anthropic.types`. A search result block wraps his text with its source and title. It shares one user message's `content` list with the question, and he defines no tool:

```python
from anthropic.types import TextBlockParam, SearchResultBlockParam

client = Anthropic()

response = client.messages.create(
    model="claude-opus-5-6",
    max_tokens=1024,
    messages=[
        {
            "role": "user",
            "content": [
                SearchResultBlockParam(
                    type="search_result",
                    source="https://docs.company.com/api-reference",
                    title="API Reference - Authentication",
                    content=[
                        TextBlockParam(
                            type="text",
                            text="All API requests must include an API key in the Authorization header.",
                        )
                    ],
                    citations={"enabled": True},
                ),
                TextBlockParam(
                    type="text",
                    text="How do I authenticate API requests?",
                ),
            ],
        }
    ],
)

print(response)
```

More articles become additional `SearchResultBlockParam` entries in the same list, all with the same citation setting.